**`skipWebFetchPreflight` and `organizationInstructions` in Claude Desktop**

`skipWebFetchPreflight` is a `boolean` managed configuration key that skips the WebFetch domain check. `organizationInstructions` is a `string` key that holds organization instructions. Claude Desktop added both in v1.37937.0, released on 2026-08-25. Their MDM names (used for plist or registry deployment) are also their JSON names, and JSON configuration places them under `workspace`.

```json
{
  "workspace": {
    "skipWebFetchPreflight": "<boolean>",
    "organizationInstructions": "<string>"
  }
}
```